**Q: If I have Claude return its grading verdict in XML tags, a strict XML parser will always handle it, right?**

Not always. The free text inside the verdict can itself contain tag-like strings. In the recorded run of the Claude Cookbook guide "Retrieval augmented generation" (July 2, 2024), the judge model, Claude 3.5 Sonnet, wrapped each verdict in `<content>`, `<explanation>` and `<is_correct>` tags. One question concerned XML tags in prompts, and the judge's explanation mentioned literal `<thinking>` and `<answer>` tags without closing them. The evaluation logged this on that question:

```
ERROR:root:XML parsing error: mismatched tag: line 9, column 2
```

Strict parsing of an LLM judge's output is at risk whenever the explanation quotes unclosed tags like these.